Lena maintains a recruiting tool, and her agent's session shows an `agent.mcp_elicitation` event waiting on a recruiter's decision. She plans to reply from a background service account.

That plan does not meet the rule for Managed Agents on Amazon Bedrock (beta): the application must send the answer while signed in as the person who created the session. The answer is a `user.mcp_elicitation_response` event posted to `POST /anthropic/v1/sessions/{session_id}/events`:

```json
{
  "events": [
    {
      "type": "user.mcp_elicitation_response",
      "mcp_elicitation_id": "sevt_<rest of the id>",
      "response": {"type": "accept"}
    }
  ]
}
```

`mcp_elicitation_id` is the id of the event being answered, 1 to 128 characters, starting with `sevt_`. The `response` object's `type` is `accept`, `decline` or `cancel`. An id that matches no such event in the session fails with a 400 error. When that error has details, `error.details.error_code` is `mcp_elicitation_not_found`.